**Agent teams in Claude Code**

An agent team is a group of coordinated Claude Code sessions managed by a lead. The sessions, called teammates, work with a shared task list (when they have the Task tools) and inter-agent messaging. The feature is experimental and disabled by default. It is the approach to pick when you want Claude to split a project into pieces, assign those pieces, supervise the workers, and keep them in sync.